**Q: What's a solid loop for fetching every page of the Anthropic Admin API usage report without risking an endless loop?**

Cap the number of pages and exit on any end signal. The Claude Cookbook's Python function `fetch_all_usage_data` does this for `usage_report/messages`, shown here without its print statements. `client._make_request` is the Cookbook's own helper, which sends an authenticated GET with an Admin API key and returns the JSON.

```python
def fetch_all_usage_data(client, params, max_pages=10):
    all_data, page_count, next_page = [], 0, None
    while page_count < max_pages:
        current_params = params.copy()
        if next_page:
            current_params["page"] = next_page
        try:
            response = client._make_request("usage_report/messages", current_params)
            if not response or not response.get("data"):
                break
            all_data.extend(response["data"])
            page_count += 1
            if not response.get("has_more", False):
                break
            next_page = response.get("next_page")
            if not next_page:
                break
        except Exception:
            break
    return all_data
```

It stops on empty `data`, a false `has_more`, a missing `next_page`, or an error. `max_pages` bounds the loop: it defaults to 10 here, and the Cookbook's CSV export allows 20.